Yuki wrote careful build instructions for her game's tooling repository, but Claude behaves as if it had never read them. Before rewriting anything, she needs to know whether the text reached Claude at all.

Claude Code can show this. In the session she runs:

```text
/context all
```

Under **Memory files** she looks for the CLAUDE.md and CLAUDE.local.md files that should load at launch. If one of them is absent from the list, Claude can't see it. She should then check that the CLAUDE.md sits in a location that gets loaded for her session. One exception matters: a `CLAUDE.md` in a subdirectory of the working directory loads on demand and never shows in this list. To open and edit the files, she uses `/memory`.